An architecture studio's administrator saved a tweak to the drawing-review plugin in claude.ai. Minutes later the pipeline uploaded its own build successfully, yet designers never received it, even though nobody had ever fixed the plugin to one version.

This is a rare case in the Claude Enterprise Plugins API. Uploads to an unpinned plugin are normally served once stored, but one can be stored without being served while a version saved in claude.ai waits for its scan. The pipeline can choose its build explicitly with the `write:plugins` scope, shown here in the Python SDK:

```python
client = anthropic.Anthropic()

plugin = client.organization.plugins.update(
    "plugin_01Hq3vX8kZcN2mB7pR4tY9wL",
    served_version_id="pluginver_01Jd5sK2nQ8wE4rT6yU1iO3p",
)
```

Setting `served_version_id` also pins the plugin. Later uploads are then stored without being served automatically, and the plugin cannot be unpinned through the API or in claude.ai.